**One wildcard name for every tunnel route**

A SAN of `*.<tunnel-domain>` covers all routes in MCP Tunnels (private beta); otherwise a DNS name must match `<route>.<tunnel-domain>`. Organizations using their own PKI face more rules for the same certificate. A CA registered on the tunnel must sign it directly, and its AuthorityKeyIdentifier has to match that CA's SubjectKeyIdentifier. Any ExtendedKeyUsage extension needs `serverAuth`. It must be currently valid, with at least RSA 2048-bit or ECDSA P-256 and SHA-256 or stronger. This is the gateway's server certificate, shown in the inner TLS handshake and never uploaded to Anthropic.